Active `wag` credentials, the vault credentials used for workload authorization grants (beta), get recorded before a self-hosted Claude Managed Agents upgrade is rolled back. What the operator saves is the API's record of each one. The caller doing this must be able to read every vault, and an `admin` is one such caller. The full rollback steps are in the documentation inside the archive of the release being left, meaning the newer one.